**Computer use and browser use: where the data lives**

The computer use tool (`computer` toolset or tool) runs client-side, and your environment, not Anthropic, captures and stores its screenshots and files. In the Claude Messages API it qualifies for zero data retention (Legacy ZDR and the beta Enterprise Frontier Safeguards ZDR) and for HIPAA readiness. The browser use tool (`browser` toolset) is client-side too: Anthropic neither runs the browser actions nor retains page content beyond standard API handling. Its ratings are ZDR eligible and not covered under HIPAA readiness.